**Advice column: building a dashboard on Claude Managed Agents**

*"I want a dashboard where people watch an agent, step in when it goes off course, and come back after closing their laptop. Does the session event stream cover that, and can I keep my model?"*

It covers all three, and note that it is in beta. Claude Managed Agents communicates through events. Opening a stream gives the live view, sending events lets a user direct, interrupt or redirect the session while it runs, and your application answers when the session pauses for input.

The closed laptop takes more care. A stream opened later starts from that moment and does not replay what was emitted earlier. To miss nothing, open the new stream, list the full event history to seed a set of seen event IDs, then tail the stream and skip whatever the history already returned. If the session has async tools, there is one more duty on reconnect: look through the history for tool calls that still wait for your answer, and answer them.

As for the model, look for its ID here:

- **Opus:** `claude-opus-4-5-20251101`, `claude-opus-4-6`, `claude-opus-4-7`, `claude-opus-4-8`, `claude-opus-5`, `claude-opus-5-5`, `claude-opus-5-6`
- **Sonnet:** `claude-sonnet-4-6`, `claude-sonnet-5`, `claude-sonnet-5-5`, `claude-sonnet-5-6`
- **Haiku:** `claude-haiku-4-5-20251001`, `claude-haiku-5-5`
- **Fable:** `claude-fable-5`, `claude-fable-5-1`, `claude-fable-5-2`
- **Mythos:** `claude-mythos-preview`, `claude-mythos-5`, `claude-mythos-5-1`, `claude-mythos-5-2`

Those five families make up the supported set for the session event stream, so a dashboard running on `claude-sonnet-4-6` or `claude-opus-4-8`, for example, can stay on that model.